# How "The AI Investment Firm" Organizes Its Advice by Strategy

Anthropic's guide "The AI Investment Firm" separates advice that holds for every investment firm from advice that depends on the kind of firm. Its team pages apply to all firms. The page titled "Key implementations by strategy" covers what is specific to each kind, and it rests on two observations: where to start with Claude depends on where a firm's people spend their hours, and each kind of firm has processes the others don't.

Nine kinds of firm receive their own starting points:

1. Fundamental long/short and multi-manager
2. Quantitative and systematic
3. Market making and high-frequency trading
4. Digital assets
5. Event contracts
6. Private equity
7. Private credit
8. Venture and growth
9. Wealth management and financial advisors

The first and last entries show how far the recommendations differ. A fundamental long/short or multi-manager firm is told to begin with coverage models in Excel, overnight earnings work and the portfolio manager's morning brief. Its distinctive process concerns pods, the firm's separate investment teams. Skills and memory are kept separate for each pod, so each team's context stays its own.

Wealth management firms and financial advisors are pointed toward client work instead. The guide's starting tasks for them are client review prep, portfolio reporting, meeting notes and follow-ups. Their distinctive process is a brief on each household, prepared before the meeting and drawn from three inputs: holdings, the financial plan and the CRM (the customer relationship management system).